Finding out who took part in a Zoom webinar and who was absent relies on the APIs List webinar participants and Get webinar absentees. Looking back at earlier events relies on List past webinar instances, List past webinar poll results and List Q&As of a past webinar. Among Zoom's classic OAuth scopes, all five are listed under `webinar:read` and also under `webinar:read:admin`, as recorded in the oauth skill of the partner-built Zoom plugin in Anthropic's knowledge-work-plugins repository.